With `oauth_exchange` as its credential supplier, a self-hosted Claude Managed Agents server can call a model gateway that takes short-lived tokens. Step one is a call to an HTTP callback that you build, at `assertion.url`, which returns an assertion: a signed statement, usually a JSON Web Token (JWT). Step two swaps the assertion at `exchange.token_url` for the access token sent to the gateway.

```yaml
inference:
  credentials:
    supplier: oauth_exchange
    assertion:
      url: "https://app.example.com/assertion"
      auth: { type: mtls, cert_file: /etc/callback/client.pem, key_file: /etc/callback/client.key }
    exchange:
      token_url: "https://login.example.com/oauth2/token"
      grant_type: "urn:ietf:params:oauth:grant-type:jwt-bearer"
```